Marcus maintains an open-source library and has merged five contributions this week. His laptop still lists the old local branches, yet the cleanup he runs finds nothing to remove.

The cleanup is `/clean_gone`, part of the Commit Commands Plugin for Claude Code. It deletes local branches marked [gone], the status for a branch that has been deleted from the remote repository, and it removes their associated worktrees first. When no branches are marked [gone], the plugin's README advises updating remote tracking:

```bash
git fetch --prune
```

The README also states a condition: branches must be deleted from the remote to show as [gone]. If Marcus merged a pull request but left its branch on the remote, the local branch will not carry that mark. After he deletes the remote branches and runs `git fetch --prune`, he can try `/clean_gone` again.